**Checklist: conditions to carry along when quoting a measured Claude cost figure**

A number from one of Anthropic's Claude Platform measurements holds for the setup that produced it. Two figures serve as practice: the $8 to $15 USD per task from Terminal-Bench 3, a public terminal-agent benchmark, and the 3.1% prompt cache break-even.

- **Name the model.** The $8 to $15 USD range belongs to Claude Opus 4.7, Claude Opus 4.8, and Claude Opus 5. The 3.1% figure belongs to Claude Fable 5.1.
- **Say what was measured.** The break-even is the share of paused turns at which the 5-minute and 1-hour cache settings cost the same, found on an issue triage job. The per-task range came from 74 tasks of Terminal-Bench version 3.0.
- **Give the platform and tools.** The Terminal-Bench 3 runs took place on Claude Managed Agents, with a custom shell tool and a custom file editor tool substituted for the platform's built-in tools.
- **Record effort and dates.** Those runs used `high` effort on August 27 to 28, 2026.
- **State the pricing basis.** The per-task costs were list prices with the 5-minute cache lifetime.
- **Report capped attempts.** Of 148 attempts by Claude Opus 4.7, 11 ended at its output cap.
- **Show the noise.** A single Terminal-Bench 3 run swings by 5 to 11 points.
- **Refuse invalid comparisons.** These scores do not line up with the public Terminal-Bench leaderboard, nor with the Terminal-Bench 4.0 results in the Claude Opus 5.5 system card.

A sentence that passes the checklist reads: "On Claude Managed Agents at `high` effort with custom shell and editor tools, Claude Opus 5 spent in the range of $8 to $15 USD per Terminal-Bench 3.0 task in August 2026, at list prices with the 5-minute cache."